A freelancer needs cards that can be dragged between columns and a chart of work remaining, and he is curious which packages an existing specification picked. Anthropic's archived repository anthropics/riv2025-long-horizon-coding-agent-demo has such a list in `prompts/canopy/BUILD_PLAN.md`, the plan for a JIRA-like app called Canopy.

Drag-and-drop Kanban boards use @dnd-kit/core v6.3.1 together with @dnd-kit/sortable. Dashboard visualizations, namely burndown, velocity and pie charts, use Recharts v3.5. The plan fills the smaller needs as well: date-fns v4 for date handling and formatting, Lucide React for consistent iconography, uuid v11 for generating unique identifiers, and React Markdown for rich text descriptions. These versions come from a repository built for the AWS re:Invent 2025 demo, which receives no further updates or security patches.